Child threads are the threads other than the primary one in a Claude Managed Agents (beta) multiagent session, such as those where subagents run, and a session can have at most 25 of them. An idle child thread keeps counting toward the 25 until it is archived with `POST /v1/sessions/{sid}/threads/{tid}/archive`. Two kinds of thread are exempt: advisor threads, used when an agent consults an advisor mid-turn, and the threads of a dynamic workflow run.